Six new hires start next month, and an IT operations manager does not want to configure an AI assistant on each laptop. She also needs a sensible order for introducing it. Firecrawl's rollout of Claude Tag, Anthropic's agent for team channels, shows one sequence. It began in the support and engineering Slack channels and in the channel for Firebrain, Firecrawl's internal collection of company knowledge, skills and tools. The team then connected GitHub and read-only BigQuery analytics. Configuration lives with the channel: each one carries its own shared instructions and tool access. Because of that, Anthropic's case study reports, a new teammate at Firecrawl can tag Claude with no local setup.